**What happens when a supplier goes quiet on a quote request**

Silence from a supplier is not read as a refusal. The status stays `no response`, `declined` is never used for it, and the sourcing event keeps running until the buyer either closes it or reaches a decision. Follow-up emails drafted to chase that supplier say nothing about competing bids. These rules belong to Step 10 of supplier-quote-request, a skill in Claude for Manufacturing, which keeps due dates, buyer-reported sends, responses and computed days past due in the Open work page's `## Sourcing events` block, or prints them flagged as not saved.